**Pages that vanished after a fresh start**

Devon was comparing three staging pages that Claude Code had opened in Chrome. He typed `/clear` to begin a new task, and the pages closed, including one he had added beside them himself.

Tabs that Claude opens are tied to the Claude Code session, along with any other tabs in the Chrome tab group that the Claude in Chrome extension creates for them. Typing `/clear` in a local session closes the tabs still tied to that session, open pages included.

There are two exceptions:

- If an agent in the session, such as a background subagent, is still running on Devon's machine, his pages stay open.
- In VS Code with Claude Code v2.1.347 or later, an existing tab that he picked from the `@browser:` list stays open.

Neither applied to Devon's CLI session, so he should finish with such pages before clearing.